**Glossary: terms in an MCP connector request**

**MCP connector.** This beta capability of the Claude Messages API lets Claude call tools that a remote MCP server hosts. The connection to that server is made by Anthropic, server-side.

**`mcp-client-2025-11-20`.** This is the beta flag that the connector requires, sent on `client.beta.messages.create(...)`.

**`anthropic.AnthropicBetaMCPClient2025_11_20`.** The Go SDK provides this typed constant for turning the connector on. Its predecessor, whose name ends in `2025_04_04`, is deprecated.

**`mcp_servers`.** This array says where each server is and what to call it. One entry looks like the following, and the token may be left out:

```json
{"type": "url", "url": "<server URL>", "name": "<server-name>", "authorization_token": "<optional>"}
```

**`mcp_toolset`.** This entry type goes in the `tools` array and refers to one server by name. The connector requires it together with `mcp_servers`, and a request that lists a server without it fails validation.

```json
{"type": "mcp_toolset", "mcp_server_name": "<server-name>"}
```

**`mcp_server_name`.** This field links a toolset to its server, so its value has to equal a `name` in `mcp_servers`. Every listed server needs exactly one toolset that names it, which rules out both zero and two.

**`default_config`.** This optional toolset field holds settings that apply by default to all of the server's tools.

**`configs`.** This optional toolset field holds overrides for single tools, with each tool's name as the key.

**Allowlist mode.** A toolset is in this mode when `default_config` is `{"enabled": false}`, so that tools start out disabled and exceptions come from the per-tool overrides.